A user changing a cart or a selection in an MCP app carousel would spam the chat if every change became a message, yet Claude should still be told about it. The widget-templates reference of `build-mcp-app`, in the mcp-server-dev plugin of anthropics/claude-plugins-official, divides the work between two calls. Terminal actions like "checkout" and "done" use `sendMessage`, which adds a user message to the conversation. Intermediate cart and selection state is passed to Claude silently through `updateModelContext`.